**Q: We're only starting to bring Claude Code into our process and can't yet agree whether the repo or Jira is authoritative. What's the least we should do in the meantime?**

Link the two. Claude Academy's AI-native SDLC playbook sets linkage as the minimum bar between Markdown artifacts, such as `spec.md` and `plan.md`, and legacy systems like Jira. The link runs both ways: every artifact notes the ID of its legacy record, and every legacy record contains the commit SHA of the Markdown file. The playbook calls this a good place to start when transitioning to the AI-native SDLC. Be aware that this option leaves you with two sources of truth, unlike the configurations that declare either the repo or the legacy system authoritative.